**What is stored and what is logged when an application uses Agent Skills**

An Agent Skill is a folder of instructions, scripts, and resources that Claude uses through the code execution tool. Using Skills produces stored data and, if logging is switched on, records of activity.

*Stored data.* Skill definitions and execution data are kept under Anthropic's standard data retention policy. Zero Data Retention (ZDR) arrangements don't cover Agent Skills, so an organization that has one still gets standard retention for this feature.

*Lifecycle events.* The Compliance API provides an Activity Feed. While an organization has the Compliance API on, the feed records when Skills and Skill versions are created and deleted. Three origins are covered: the Claude Console, a CLI sign-in, and a Developer API key. Recording is not retroactive. Suppose a developer uploads a Skill version on Monday and the Compliance API is switched on that Wednesday: Monday's upload was never recorded and can't be recovered. Setup has to come before any reliance on the trail.

*Requests on cloud platforms.* On two platforms, auditing Skills API requests means enabling the cloud provider's own logs.

- Claude Platform on AWS uses AWS CloudTrail data events.
- Claude Models on Google Cloud (Anthropic managed) uses Data Access logs, part of Cloud Audit Logs.

The Google Cloud case has a gap, because Data Access logs can miss actions taken in the Claude Console. A team on that platform whose members also manage Skills in the Console covers those actions by turning on the Compliance API and reading its Activity Feed alongside the Data Access logs.